**Q: Am I right that Mid-Ohio Food Collective scoped out Houston's food bank in just one meeting?**

Yes, in a single working session, according to Anthropic's case study. The Houston food bank serves roughly 1,600 partner agencies across 18 counties. Mid-Ohio Food Collective mapped that food bank's entire neighbor-services model against FreshTrak, the software platform the Ohio organization builds for pantries and food banks, and left with a 90-day build plan. What came out of the session was the plan rather than a finished deployment. The case study gives Houston as an example of FreshTrak reaching more food banks across the country.